# Two caps on a single Message Batch

Message Batches, the groups of Claude Messages requests submitted to the Message Batches API for asynchronous processing, have a count cap and a size cap. The count cap is 100,000 Message requests. The size cap is 256 MB. Both apply to every batch, and the one reached first sets the limit, so a batch has to satisfy the two conditions together.